Claude Managed Agents, the Claude Agent SDK, and Claude Code each fit a different need, although all three provide the agent loop, tool execution, and runtime. Claude Managed Agents runs agents in Anthropic's managed infrastructure. The Claude Agent SDK builds agents that run in a process you operate. Claude Code is an agentic coding tool to which you delegate coding tasks for Claude to carry out.